**Do typed response objects throw away unknown properties?**

*I've used typed clients that silently drop anything they don't model. I assume the Ruby SDK for Claude does this too, so I'd need to parse raw JSON myself?*

You don't need to. Response objects in the Anthropic Ruby SDK inherit from `Anthropic::Internal::Type::BaseModel`, which gives access to all fields, unknown ones included, through square brackets and a symbol:

```ruby
anthropic = Anthropic::Client.new
message = anthropic.messages.create(
  max_tokens: 1024,
  messages: [{role: "user", content: "Hello, Claude"}],
  model: :"claude-opus-5-6"
)

puts(message[:my_undocumented_property])
```

Replace `:my_undocumented_property` with the name of the undocumented property you want. Pattern matching such as `obj => {prop: prop}` destructures known fields, so use bracket indexing for undocumented ones.